**An event went missing right as my worker connected**

*So our Python worker attaches to a Claude Managed Agents session, pages through old events, then subscribes. Now and then a tool call never shows up. What are we doing wrong?*

The order is reversed, and an event can land in the gap between those two steps. Open the stream first and list the history second:

```python
async with await sessions.events.stream(session.id) as stream:
    async for event in sessions.events.list(session.id):
        track(event)
    async for event in stream:
        track(event)

def track(event):
    if event.id in seen:
        return
    if event.processed_at:
        seen.add(event.id)
```

An event may then arrive through both paths, so `track` skips IDs in the `seen` set. Add an ID only once the event has a `processed_at` value. Follow this order on every reconnect as well; `sessions` is `AsyncAnthropic().beta.sessions`.